A librarian at a historical society has hundreds of loose biographies, letters and meeting notes, and a volunteer developer who wants to connect the people and places in them. The volunteer needs a worked example to follow. Anthropic's Claude Cookbook has one, "Knowledge graph construction with Claude", published on March 23, 2026. It is a Python walkthrough that turns unstructured text into a knowledge graph, meaning entities stored as nodes and typed relations stored as edges. Claude handles four jobs in it: extracting entities, mining the relations between them, deduplicating names that refer to the same thing, and answering multi-hop questions over the finished graph. The walkthrough uses `claude-haiku-5-5` for extraction and `claude-sonnet-5-5` for entity resolution and summarization, so the volunteer can swap in the society's documents and follow the same stages.